**Q: How do I see an agent's versions from Rust? Is there a retrieve or create call for them, as there is for skill versions?**

Versions of a Managed Agents agent have only a list call. In the Anthropic Rust SDK, the beta resource `client.beta().agents().versions()` has a single method, `list(VersionListParams)`. It sends `GET /v1/agents/{agent_id}/versions`, and awaiting it returns a `Page<BetaManagedAgentsAgent>`.

```text
list(VersionListParams)  GET /v1/agents/{agent_id}/versions  -> Page<BetaManagedAgentsAgent>
```

The items in that page use the agent type itself, `BetaManagedAgentsAgent`, and not a dedicated version type. Skills work differently: `client.skills().versions()` has `create`, `retrieve`, `list` and `delete`, and it uses a `SkillVersion` type.